**Seeing the whole change before it starts**

Henrik, a senior developer at a furniture retailer, has to swap out the component that stores user sessions, and he knows the change will reach many files. His habit is to begin every request to Claude Code with a long plea not to edit anything until he has seen what is involved.

Plan mode in Claude Code, the coding agent that reads repositories and edits files, is made for a change that spans multiple files and whose full scope needs review before any edits are made. Henrik presses **Shift+Tab** until the mode indicator shows "plan," and then enters his request:

```
> refactor the auth module to use the new session store instead of SessionCache
```

Claude Code responds with a plan for him to review, and it edits no files until he approves.